Because AI keeps evolving, a teacher's thinking about AI ethics and practice has no end point. One concrete action for the current year, written into the teacher's own statement of AI values, is how the educator commits to staying thoughtful. Claude Academy's AI Fluency for K-12 Educators course asks for this addition to the personal AI value document in Lesson 8.